**Q: I'm assembling a model lifecycle timeline for our team wiki. What date goes next to Claude Opus 3, and what kind of event was it?**

Use June 30, 2025, and label the event a deprecation announcement. On that date, Anthropic's Claude Platform release notes announced the deprecation of the Claude Opus 3 model. Keep it separate from retirement entries on your timeline. For comparison, the deprecation of Claude 2, Claude 2.1 and Claude Sonnet 3 was announced on January 21, 2025, and those models were retired on July 21, 2025, after which all requests to them returned an error. The June 30 entry for Claude Opus 3 gave no retirement date and pointed to the Model deprecations page for details.